**Q: The local session IDs in the Claude Compliance API look like encoded data after the prefix, something like `clls_eyJ2IjoxLCJvIjoiOWEx…`. Can I decode that part and rely on what's inside?**

Don't build on it. The `id` of a local session should be treated as an opaque string, because its format may change without notice, and code that parses the contents could break. What you can count on is that the ID is prefixed `clls_` and is unique within the parent organization.

Store the value as it arrives and pass it back as `local_session_id` in `GET /v1/compliance/apps/sessions/local/{local_session_id}`. For details such as the organization or the user, read the session object's own fields, `organization_uuid` and `user`.